Each customer of a factory-maintenance software vendor picks where its Claude traffic runs: some chose Google Cloud, some AWS, some Microsoft. The vendor wants one approach to resending declined requests rather than separate retry code per deployment.

Client-side fallback is SDK middleware that retries a refused request on the models a developer lists. It is available on these platforms:

- Claude API
- Claude Platform on AWS
- Amazon Bedrock
- Amazon Bedrock (bedrock-runtime)
- Claude Models on Google Cloud (Anthropic managed)
- Claude Models on Google Cloud (Google managed)
- Microsoft Foundry

The status is beta on all seven, including the Claude API itself. For the middleware to act, call the beta Messages method, such as `client.beta.messages.create`, and supply a fallback list that isn't empty. Calls outside the beta namespace pass through untouched.